**Keeping Workforce Identity for Vertex in Claude Desktop after October 7, 2026**

A Vertex setup meant to use Workforce Identity was due to switch to Google sign-in after October 7, 2026 if it relied on an implied reading. The affected configurations had `inferenceVertexWorkforceAudience` present, `inferenceVertexOAuthClientId` absent, and the credential kind set to `interactive`. Claude Desktop v1.40609.0, released on 2026-08-27, announced this for third-party (3P) deployments. Preserving Workforce Identity required naming it outright in the credential kind:

```
inferenceCredentialKind: "workforce"
```